A hostname that resolves through DNS to a private IP address gets past the request-forgery (SSRF) check, a listed TOCTOU (time-of-check to time-of-use) limitation. The check matches hostname patterns only, blocking known metadata hostnames and private or link-local IPs written literally, and does no filtering on sockets. The project's README treats the risk as mitigated because the threat model is the user's own machine, and it names complete socket-level filtering as follow-up work. The limitation applies to mcp-server-fhir, the experimental FHIR server in anthropics/healthcare.